A customer support manager has inherited a feedback questionnaire from a colleague who left. Nobody remembers which answers lead to which follow-up questions, and responses keep piling up unread.

Both problems fall within the Ninout connector for Claude. The connector lets Claude analyze the structure and branching of existing forms, so the manager can ask it to explain how the inherited questionnaire is laid out and how its paths split. It also lets Claude aggregate and analyze collected responses, with the results discussed right in the chat instead of on an admin screen.

In practice, he asks about the form's structure first, then asks for the responses to be aggregated and analyzed. This assumes his company has an Ask One, CREATIVE SURVEY, or Fan Fan Fan account and a contract for the Ninout MCP option.